A campground reservation service has cloud accounts with more than one vendor, and its architect needs to know which of them can host the model calls for a booking assistant. She assumes that every version of the sample code runs everywhere.

In Claude for commerce, Anthropic's open-source blueprint for shopping and merchant agents, the answer depends on the runtime path, meaning which of the three implementations you build on. The Messages API runtime and the Claude Agent SDK runtime run against the Claude API, Amazon Bedrock, Claude Models on Google Cloud (Google managed), or Microsoft Foundry, or through your own gateway. The Claude Managed Agents path runs on the Claude API. If she wants the calls on Bedrock, Google Cloud or Foundry, she picks the Messages API or Agent SDK implementation. If she prefers Claude Managed Agents, she plans for the Claude API.